**How big was the final comparison in Anthropic's latency cookbook, and did one setup win outright?**

No setup won outright. The Claude Cookbook "Latency Optimization on the Claude API", published November 2, 2026, ran a multivariate test of 32 agent settings. Two loop changes were each switched on or off: prefetch, which saves the agent's first lookup, and bigger pages for its lookups. They were crossed with eight model settings: Haiku 5.5 at medium and high effort, Sonnet 5.5 at low, medium and high, and Opus 5.5 with fast mode at low, medium and high. Every setting ran all 154 tasks for three rounds.

Of the 32 settings, 25 cleared the 95% accuracy bar, yet none was fastest on every latency measure. Latency changes with service conditions, so a rerun may give different results.